**A Java tool that will not start in the srt sandbox**

When a jlink'd Java runtime refuses to start under Anthropic Sandbox Runtime (srt), one cause is a build that lacks the `java.instrument` module and so cannot load agents. The fix is to unset `JAVA_TOOL_OPTIONS` in that tool's command. Every JVM shows a related sign on stderr, the line `Picked up JAVA_TOOL_OPTIONS: …`. Both effects come from srt's Java proxy agent, injected through that variable on macOS and Linux. Proxy properties given with `-D` on the JVM command line take precedence over the agent, and an inherited value of the variable is kept unless it is a denied credential env var.